Henrik reviews pull requests for a furniture retailer's online shop, and he had two housekeeping questions about Claude Code. Could the files holding its plans be kept in a folder that the team chose? And when a colleague produced a change from a session on the web, was there a way to trace the change back to that session?

Claude Code 2.1.9 answered both. It added the `plansDirectory` setting, which customizes where plan files are stored, so the team could point it at their preferred location. The release also added session URL attribution to commits and PRs created from web sessions. That attribution was specified for web sessions: a commit or pull request created from one carries the session's URL, which is the link Henrik wanted when reviewing.